A founder running a small software company builds agents on Anthropic's API and wonders whether those agents can get better at their jobs over time instead of staying the same from one run to the next. The Claude changelog entry of May 6, 2026 speaks to that question. In it, Anthropic announced dreaming for Claude Managed Agents, describing it as a way to build agents that improve themselves. Dreaming reviews past sessions and saved memory, removes duplicates and outdated notes, and finds patterns that help agents improve. The entry lists API as the account type and Memory as the feature, so it concerns developers like this founder. It was announced as a research preview, and access has to be requested.